A product designer is tired of handing mockups to engineers and waiting for a feature to be built. He is curious whether people in his role ship code anywhere. At Jane Street, a global trading firm that deploys Claude nearly wall-to-wall, they often do. According to Anthropic's case study, designers there now often write production-ready code for features and hand it directly to developers to merge. Developers remain the ones who merge it. The case study gives this as an example of use spreading well beyond the research teams. Within research itself, Jane Street is bringing AI agents deeper into the work as their results become more reliable.